A cancer biologist comparing tumor tissue against healthy tissue from the same animals gets an empty list of mutations. On a related project with an unusual genome, a quality-correction step keeps failing.

The troubleshooting reference of the nextflow-development skill, from the bio-research plugin in Anthropic's knowledge-work-plugins repository, covers both cases for the nf-core Sarek pipeline. When the variant caller Mutect2 finds no variants, it advises verifying the tumor/normal pairing and checking the samplesheet's `status` column, where 0 means normal and 1 means tumor.

When BQSR (base quality score recalibration) fails, the reference says to check the known sites for the genome. For non-standard references, the step can be skipped:

```bash
--skip_bqsr
```

The reference ties skipping to non-standard references, which fits her second project. For the first, she reviews the pairs and the 0 and 1 values.